An admin at a construction company read that Claude can now produce summaries of how teams use it. His organization is on an Enterprise plan, yet the feature is not active for him, and he wonders whether something is broken.

Nothing has to be wrong. The feature is smart reports, which cover the work getting done with Claude, what it costs, and where sessions run into friction. In its September 10, 2026 announcement, Anthropic said that smart reports are in beta on Enterprise plans and are off until an Owner turns them on. Having the Enterprise plan is therefore only one of the conditions.

His next step is to ask the organization's Owner to turn smart reports on. Once that is done, an admin can pick a team, a time range, products and questions, and receive a report in a few hours.